Running Claude Code on Microsoft Foundry without keeping an API key anywhere is possible. On your own machine, run the Azure CLI sign-in:

```bash
az login
```

Make sure neither `ANTHROPIC_FOUNDRY_AUTH_TOKEN` nor `ANTHROPIC_FOUNDRY_API_KEY` is set. With both empty of any setting, Claude Code turns to the Azure SDK default credential chain for its tokens, and that chain covers remote workloads as well as local ones. This approach is the Microsoft Entra ID method.